**Release status and eligibility: two properties of a platform feature**

A feature on Claude Platform carries a release status and a data-handling status, and the two answer different questions. The agent toolset of Claude Managed Agents illustrates both. This toolset is the group of built-in tools (`bash`, `read`, `write`, `edit`, `glob`, `grep`, `web_fetch` and `web_search`) that Claude can use autonomously within a session.

Release status tells a developer how the feature is reached. The agent toolset has beta status whichever model the agent uses, so an agent on `claude-opus-5-6` and an agent on `claude-haiku-4-5-20251001` both use a beta feature. Access depends on a beta header, the mechanism that lets developers use experimental features and new model capabilities ahead of their arrival in the standard API. The value required for the toolset is:

```
managed-agents-2026-04-01
```

Data-handling status tells a developer which arrangements the feature qualifies for. Claude Managed Agents is not eligible for HIPAA. That status covers all Managed Agents sub-features, so the agent toolset shares it, and an agent that enables only some of the built-in tools is still a Managed Agents agent under the same status. For zero data retention (ZDR), Managed Agents is also not eligible, except for self-hosted Managed Agents under Legacy ZDR.

These data-handling terms apply to three endpoints: `/v1/agents`, `/v1/sessions` and `/v1/environments`. A developer who wants to know whether a service falls under them can look for calls to those paths. The ZDR entry has the self-hosted exception, while the HIPAA entry lists no exception.